Midway through a refactor, a game developer named Elif decides that the last hour of edits was a mistake and asks Claude Code to put the code back to an earlier point. Part of the restore fails with `Couldn't restore N files: the backup is missing or the file can't be written`, where `N` is the number of files affected.

The message names two possible causes: Claude Code has no backup of the file, or it can't write to the file. The recovery has two steps, in order. Elif first makes the files that failed writable. Then she restores those files from version control, the system that keeps her project's committed history. For her project, that means fixing the permissions on the affected files and then bringing back their committed versions from the repository.